A team behind a coding agent already reveals and withdraws tools by reference, pointing at tools declared in `tools`, with the beta header `mid-conversation-tool-changes-2026-07-01`. They now want to define new tools inside messages too, and their plan is to stack two headers and keep two sets of ordering checks.

One header is enough on the Claude API. The beta `inline-tools-2026-09-15`, which enables definitions by value inside an appended `role: "system"` message, also covers changes by reference. The team sends `inline-tools-2026-09-15` and does not need to send `mid-conversation-tool-changes-2026-07-01` as well.

Their ordering checks carry over, since the placement rules for tool changes are the same under both headers. That includes the rule against a tool change directly after a paused assistant turn, so the agent must avoid appending a `tool_addition` or `tool_removal` at that position.